Where should a conversation summary save space? The model's own explanations and reasoning are the place, since they can be reduced to conclusions and outputs. What the user said, asked for, shared, or established stays near its original wording. No trimming may remove anything from six protected categories (problems, options, decisions and constraints, current state, open items, and exact details), which are covered fully even at the cost of length. This weighting comes from Anthropic's instruction for client-side compaction with Claude Fable 5.1.